**After a client-side retry onto another model, how can I tell whether Claude Fable 5.2's reasoning got discarded? There's no error to catch.**

Send the `thinking-binding-controls-2026-08-01` beta header and read `input_transformations`. It lists each dropped block with `reason: "model_binding_mismatch"`.

The lack of an error is expected. When a conversation moves from Claude Fable 5.2 to another model, the API drops the thinking blocks that model can't read, and the request succeeds. You aren't billed for the dropped input tokens. This applies whether the move comes from a client-side retry like yours, a router switch, or a classifier refusal fallback, and it includes moves to Claude Fable 5.